A finance analyst builds a pie chart of integration usage by team, and the slices add up to more than the company total. She suspects a bug in her spreadsheet.

The spreadsheet may be fine. Her numbers come from the Claude API's Get Connector Usage endpoint (Claude Enterprise plan, API key with the `read:analytics` scope), grouped by RBAC (role-based access control) group:

```
GET /v1/organizations/analytics/connectors?date=2026-03-10&group_by[]=rbac_group_id
```

Grouping by `rbac_group_id` attributes a user to every group they held at any point during each covered UTC day. A person in two groups, or one who moved between groups that day, is counted under each. The grouped rows are therefore not an exclusive partition and can sum above org-level totals. A bar chart comparing groups suits this data better than a pie, and the company figure should come from an ungrouped request.